**Agent view in Claude Code: one place for parallel sessions**

Claude Code can run several sessions at the same time, and each session can act as an agent working on its own task. Running agents in parallel creates a bookkeeping problem for the developer. In Anthropic's description, someone doing this before May 2026 had probably been juggling multiple terminal tabs, a tmux grid, and "an overloaded mental ledger" of what needed attention next.

Anthropic introduced agent view on May 11, 2026 as its answer to that problem. The feature is part of the Claude Code command-line interface (CLI), and it gathers all of a user's sessions into a single place where they can be seen, managed and interacted with.

The working model is to step in only when asked. A developer starts new agents, sends them to the background, and returns to one when Claude needs something. To support that, agent view makes three conditions visible at a glance:

- agents that are waiting on the user
- agents that are still working
- agents that are done

Anthropic says this overview is what lets one person steer many agents at once.

At its launch, agent view was offered as a Research Preview. It was available on the Pro, Max, Ultra, Team, Enterprise and Claude API plans. The feature is opt-in, and a user turns it on by running this command:

```
claude agents
```

The usual rate limits apply to agent view.